Existing code elsewhere in a repository can serve as inspiration for the problem at hand, and Spotify noticed an agent using it that way in its large repositories, where the backend exceeds 20 million lines. Niklas Gustavsson reported the observation to Boris Cherny on Office Hours, saying one thing the company found was how good Claude is at this. His comment referred to Claude generally and was not tied to a specific model version.